**I'm looping over my tools array and setting `defer_loading: true` on all entries. Any reason not to?**

There are two. In the Claude API, `defer_loading: true` keeps a tool out of Claude's context until the tool search tool finds it, and some entries need to be present from the start.

First, never defer the tool search tool itself, whether you use `tool_search_tool_regex_20251119` or `tool_search_tool_bm25_20251119` (both supported on Claude 4.5 and later models). Your loop has to skip that entry. At least one tool must remain non-deferred, and normally it is the search tool.

Second, leave the flag off your 3–5 most frequently used tools. Those load into context immediately, so Claude can call them without running a search beforehand. The rest of the catalog can be deferred.